**The Param form of the Compliance Settings state (Claude API, beta)**

Two objects with names ending in `Param` express an enabled or disabled state in the Claude API's beta Compliance Settings. For enabled, the object is `BetaComplianceSettingsStateEnabledParam`:

```json
{"type": "enabled"}
```

For disabled, the object is `BetaComplianceSettingsStateDisabledParam`:

```json
{"type": "disabled"}
```

Each object lists `type` as its field, with a single permitted value. The type that accepts either of these two objects is named `BetaComplianceSettingsStateParam`.